**Why does srt stop sandboxed commands from creating user namespaces? Surely an unprivileged process couldn't make one anyway.**

It could, because creating a user namespace takes no capability. In Anthropic Sandbox Runtime (`srt`) on Linux, every write deny is a read-only bind mount, and a bind protects a path only in the mount namespace it was made in. A process that creates a user namespace gets a full capability set over a private copy of the mount tree, and from that copy the binds can be removed. For this reason a sandboxed command may not create one by default: the option that permits it, `allowNestedUserNamespaces`, defaults to false.